`claude plugin install <name>@<marketplace>`, run in the shell, re-downloads a Claude Code plugin whose install directory is missing even though its record exists. That makes it the fix for `Plugin "<name>" not cached at <path>` when the plugin is not one that a repository's `.claude/settings.json` enables.

```shell
claude plugin install <name>@<marketplace>
```

Follow it with `/reload-plugins` in the session. The entry then leaves the **Errors** tab of `/plugin`, and the plugin shows under **Installed**.